**I built a handy code-review helper agent in one repo. Can Claude Code use it everywhere without me pasting the file into each project?**

Move the definition to `~/.claude/agents/`. Subagents defined there are available across all your projects on that machine. The format is the same as a project's `.claude/agents/`, so the file needs no rewriting: it is a Markdown file with `name` and `description` frontmatter that defines the subagent's own system prompt, tool access, and optionally its own model.

Either you or Claude can invoke the subagent, and each one runs in its own context window when invoked.